**Q:** We extract data with structured outputs and parse the result immediately. I was planning to delete our refusal-handling branch now that `fallbacks` is on. Safe?

**A:** Leave the branch in. Server-side fallback, in beta on the Claude Messages API, normally reruns a request on another model after a safety classifier declines it. When the request also uses structured outputs or strict tool use, though, you can receive a refusal with no further fallback attempt.

Check `stop_reason` before you parse. A value of `refusal` means no model answered, even if `usage.iterations` holds a `fallback_message` entry, since that entry only says a fallback model ran. Anthropic's reference on server-side fallback responses describes the specific cases under its heading on structured outputs and strict tool use.